`marketplace_created` is an activity type in the Claude Compliance API activity feed, which is read with `GET /v1/compliance/activities`. It records that an admin created an organization marketplace. The activity identifies the new marketplace through `marketplace_id`, a string holding the marketplace's tagged ID. Two optional fields can accompany it: `attestations`, an array of objects, and `default_installation_preference`, a string or null that gives the default installation preference the marketplace was created with.